A person who multitasks while Claude Code works can miss the moment when Claude asks for permission or waits for input. The claude-automation-recommender skill in the claude-code-setup plugin addresses both with Notification hooks. To signal that Claude is ready for input, it suggests a sound or notification tied to the `idle_prompt` matcher. To surface permission requests, it suggests a sound, a desktop notification or a log of the requests, tied to the `permission_prompt` matcher.